**Which doors have locks?**

Before handing a seat-allocation agent to a theater's operations staff, a contractor writes notes on what a visitor must present at each entry point. She assumed one password guards everything, but the listeners of a self-hosted Claude Managed Agents server differ.

- **Console webpage:** Anyone who can reach it can load the page with nothing. To do anything in the console, a person signs in through your identity provider.
- **Prometheus metrics endpoint:** It asks for no credential, so its listening address decides who can read it. It is off by default.
- **Egress gateway listener:** It asks for the gateway's key. The gateway is an optional proxy between sandboxes and the internet, and this listener is also off by default.

The console shares the API's address, `127.0.0.1:8400` by default, which only the same machine can reach.